**I assumed the compliance feed only tracked admin keys being created and deleted. If somebody renames or deactivates one, is that invisible?**

No, those changes have their own activity type. `GET /v1/compliance/activities` in the Compliance API returns `admin_api_key_updated` when an admin API key is renamed, activated or deactivated, and `admin_api_key_id` identifies the key.

The optional `updates` array gives the field-level changes. Each entry has three fields:

- `type`: the field that changed, one of `"name"`, `"status"` or `"unspecified"`
- `previous_value`: a string with the value immediately before the change
- `current_value`: a string with the value immediately after the change

For a rename, an entry with `type` `"name"` shows the old name in `previous_value` and the new one in `current_value`.